**Q: Our practice hasn't connected a custodian. Will my `/pre-meeting` docs be full of "pending" placeholders for custodian data?**

They won't. The `/pre-meeting` template in Anthropic's Claude for Financial Advisors plugin allows a "— pending" marker only when it names a system the prep actually reads, so with no custodian connected the marker never names the custodian. The items that depend on one, "Open account alerts" and "Scheduled transfers", are left out instead. Analytics are treated similarly. When no analytics ran, the "Current positioning" line and the "Portfolio analytics" block are omitted, with no "pending" marker and no line saying they weren't run. For current positioning, this holds whether the platform isn't connected or the advisor declined the save.